After a conversation about sleep trends or workout patterns in Claude for Android, the health details are not stored in Claude's memory unless the user has changed the default. A person who wants Claude to be able to retain health-related context from chats turns on the setting called **Include sensitive topics in memory**, after which Claude may remember it. Reading health data from Health Connect is itself in beta, available on Pro, Max, and Ultra plans only, on Android 14 or later, and in the US.